**Managed CLAUDE.md in Claude Code**

A managed CLAUDE.md is a centrally deployed instruction file that an organization installs for Claude Code. Like any CLAUDE.md, it is a markdown file of persistent instructions read at the start of a session. Its reach is the whole machine: it applies to all users, in any repository they open. Guidance that concerns only one repository does not belong in it, and a team commits a project CLAUDE.md for that purpose instead. One exception limits its reach: a session started with CLAUDE.md loading turned off altogether does not load the managed content.